A developer building a recipe-suggestion app sends her first request through Claude Models on Google Cloud (Anthropic managed) and gets HTTP 403 back. She rewrites the prompt twice, and the response doesn't change.

Access control is the place to look. Claude Models on Google Cloud (Anthropic managed) uses Google Cloud IAM to decide who may call what. Each API route requires exactly one permission from the `claude.googleapis.com` service, and Google Cloud answers with HTTP 403 when the caller lacks it.

To fix the error, she identifies the route, finds its permission and makes sure the caller holds it. Her app calls `POST /v1/messages`, which requires `messages.create`. Two predefined roles, which are ready-made bundles of permissions, contain it: `roles/claude.user` and `roles/claude.admin`. She grants `roles/claude.user` on the Google Cloud project.